**The label changed after the last workspace left**

A moving-company quote bot has been retired, and its workspace was taken off the firm's bucket. The Claude Console now shows Draining where it used to show Active, and the developer reads this as permission to delete the bucket.

Both labels describe an External Storage, Anthropic's record of a bucket used for customer-owned storage in Enterprise Frontier Safeguards (EFS, in beta). Active is the Admin API status `active`: at least one workspace is set to use the bucket, which can be true before any objects arrive. Draining is the status `draining`: no workspace uses the bucket now, but at least one did before.

Deleting would be a mistake. A `draining` bucket must be kept, along with Anthropic's access to it.